**`confirm`: the limits of what an approval knows**

`confirm`, the callable that approves or refuses each call in Claude's beta SDK toolsets (Python and TypeScript), decides on partial information. For a browser call, the approval rests on the last state report from the driver. The page may change after that report, and the SDK doesn't look at it again before running the call. For a computer call, `confirm` receives the tool and its input without the screen, which isn't enough to tell what a click at a given point does.